**The deadline of a Claude Enterprise domain claim and unmigrated accounts**

The 30-day deadline of a Claude Enterprise domain claim, the process that moves personal Claude accounts on a verified company domain into an Enterprise workspace, deactivates any personal account that hasn't been migrated by then. A person who made no migration choice is given a fresh Enterprise account by default. Their data is emailed to them, but they can no longer access the personal account itself.